**Listing Message Batches on Google Cloud (Anthropic managed): what URL and what auth?**

Put the project and the workspace ID in the URL, and use a gcloud access token as the bearer token:

```bash
curl https://claude.googleapis.com/v1/projects/$ANTHROPIC_GOOGLE_CLOUD_PROJECT/locations/global/workspaces/$ANTHROPIC_GOOGLE_CLOUD_WORKSPACE_ID/invoke/v1/messages/batches \
    -H 'anthropic-version: 2026-10-21' \
    -H "Authorization: Bearer $(gcloud auth application-default print-access-token)"
```

This is List Message Batches, from the beta API reference, as called on Google Cloud (Anthropic managed). The host is `claude.googleapis.com` and the location segment is `global`. `$ANTHROPIC_GOOGLE_CLOUD_PROJECT` fills in the project, `$ANTHROPIC_GOOGLE_CLOUD_WORKSPACE_ID` fills in the workspace, and the endpoint path `/v1/messages/batches` follows `/invoke`. The command `gcloud auth application-default print-access-token` produces the token that goes in the `Authorization` header, and `anthropic-version` is set to `2026-10-21`.